Half an hour before a client demo, a consultant finds that her Mac app no longer gets into its embedded Zoom meeting. There is no time to read nine documents, and she needs a quick list of things to check.

The `zoom-meeting-sdk-macos` skill in the partner-built Zoom plugin (GitHub repository anthropics/knowledge-work-plugins) includes a file for this. Under its "Operations" heading, the skill links to `RUNBOOK.md` and describes it as a "5-minute preflight and debugging checklist." The description names two uses for Zoom Meeting SDK integrations on macOS: a preflight pass before running, and debugging when something has broken.

She opens `RUNBOOK.md`, which the skill links from the same folder as its `SKILL.md`, `partner-built/zoom-plugin/skills/meeting-sdk/macos/`, and works through it. If the checklist does not settle the matter, the skill also points to `troubleshooting/common-issues.md`.